**Decision guide: which display mode for an MCP App in Claude**

MCP Apps are interactive interfaces that Claude shows within a conversation. A display mode is where the app appears, and there are four placements: inline as a card, inline as a carousel, in a side panel beside the conversation, or full screen. Each one suits different content and brings its own constraints, so start from what the user needs to see.

**Is it one compact, focused thing?** Choose an inline card, which is embedded directly in the conversation. It suits a status update or confirmation, a simple data display or selection, a brief summary with optional expansion, or a quick action that continues the conversation.

**Is it a set of comparable items to browse?** Choose an inline carousel. Items sit side by side, and users swipe or scroll horizontally through them. Product listings, search results, location or venue options and media galleries all belong here.

**Will the user keep chatting while watching the app update?** Choose the side panel, which keeps the app open beside the conversation on web and desktop. Documents, boards and maps that the user and Claude work on together are typical.

**Does the task need more space than inline allows?** Choose full screen, which fits dashboards, detailed analysis tools and document editing.

One caveat affects the side panel: it isn't available in every organization or conversation. Where it is missing, a fullscreen request that comes from a click or key press in the app opens the app full screen, provided Claude offers that mode.